An interviewer who makes people re-type what they have already written has failed an interviewer's first job. That reasoning explains a default request used during setup of the commercial-legal plugin (GitHub repository anthropics/claude-for-legal): "Paste a link or a doc, or give me the short version." It applies to any answer of more than a sentence. A link or pasted text is sought first, ahead of typing from memory, for material that is probably on file: a playbook, escalation matrix, company description, handbook, style guide, matter portfolio or jurisdiction list. The plugin's cold-start-interview skill gives Claude this instruction.